The marketing team at a bike retailer changed a product's launch date, yet @Claude in their Slack channel keeps mentioning the old one. People correct it by hand in each thread and wonder where the outdated detail lives.

Claude Tag, the Slack integration offered in beta on Team and Enterprise plans, builds context by remembering relevant information from the channels it is in. It keeps this memory per channel and per workspace. A stale date can therefore be part of what Claude remembers for that channel or for the Slack workspace.

The fix goes through an Owner of the Claude organization. Owners can view, edit and delete Claude Tag's memory, so the team asks theirs to look at what is stored, then correct the date or remove the entry. Both levels are worth checking, because context is kept for the channel and for the workspace.